Claude Cowork can now run in the cloud, according to the Claude changelog entry of December 11, 2026 in which Anthropic retired Dispatch. Because Cowork runs in the cloud, a user can start a task and check on it from the web, from desktop, or from mobile, and none of this requires Dispatch.